# Lab exercise: walk a session list, then retire one entry

You need a Python SDK `client` and an `agent` with a few Claude Managed Agents (beta) sessions.

**Task 1: print everything.** `GET /v1/sessions` delivers results page by page, and `limit` sets the page size. Run this loop:

```python
page = client.beta.sessions.list(limit=1, agent_id=agent.id)
while True:
    for listed_session in page.data:
        print(f"{listed_session.id}: {listed_session.status}")
    if page.next_page is None:
        break
    page = client.beta.sessions.list(
        limit=1, agent_id=agent.id, page=page.next_page
    )
```

The exit test works because `next_page` is `null` (`None` in Python) when nothing is left. A forward-only pass can also iterate the page object directly.

**Task 2: vary the requests.** Change the second `limit` to a larger number. The loop still works, since the page size and most filters can change between requests. A `created_at` filter needs more care: altering it so that the cursor's position falls outside it yields a 400 error.

**Task 3: archive one session.** Pick a listed session, call it `session`, and read its current status:

```python
retrieved = client.beta.sessions.retrieve(session.id)
print(f"Status: {retrieved.status}")
```

If the status is `running`, neither archiving nor deleting is allowed. Send a `user.interrupt` event with no other event alongside it and wait for `idle`. For this exercise, choose a session with no open workflow run, because an open run might make archiving fail with a 400 error even at `idle`. Then call:

```python
client.beta.sessions.archive(session.id)
```

The session now takes no new events, and its history is preserved.